**Two places to set for full human review**

Getting a person to approve each call in a toolset takes a setting at two levels, because the more specific level wins. In the Amazon Bedrock beta of Claude Managed Agents, per-tool entries live in `configs` (`Configs` in C# and Go), and an entry's policy overrides the toolset's. Change every entry that names a different policy, and change the toolset's `default_config.permission_policy` (`defaultConfig.permissionPolicy` in Java and PHP, `DefaultConfig.PermissionPolicy` in C# and Go). The value for both is `{"type": "always_ask"}`.